The `[agent token removed]` replacement in self-hosted Claude Managed Agents handles only a simple echo of an agent identity token, the signed JWT sent with an agent's MCP calls. A typical case is an MCP tool's error message that repeats the token. It does not stop an MCP server from writing the token into a tool result in fragments or in some other encoding. Such a result is read by the model and is open to anyone who can read the session's events, including the worker that runs shell and file tools.